Claude Opus 5.5, after analyzing slowed growth at a hypothetical retail company in an Anthropic demo, turned the analysis into a document that held charts and interactive elements alongside text. One element was a slider showing how sales change with the distance between a new store and an existing one. A teammate reviewed the doc at the same time. The manager then asked Claude to turn it into board slides that opened with the answer.